A request comes in to the inventory agent that Marcus is testing: compare three quotes for camp stoves. Nobody has said the words "pick a vendor," and Marcus wonders whether the vendor-ranking instructions are meant to apply.

They are. In StockPilot, the Code with Claude 2026 workshop in Anthropic's anthropics/cwc-workshops repository, the `supplier-selection` skill states its scope in the `description` field at the top of its SKILL.md file:

```
name: supplier-selection
description: How to rank and pick a supplier for a SKU. Load this whenever a task involves choosing a supplier, comparing quotes, or creating a purchase order.
```

The first sentence gives the subject: ranking and picking a supplier for a SKU, the code that identifies one product. The second names three triggers, which are choosing a supplier, comparing quotes and creating a purchase order. Marcus's request falls under the second.